To reduce the cognitive burden on overwhelmed customer service agents, SK Telecom gives them document search and answers in real time, with relevant information delivered automatically. The solution that does this is called In-Call Assist, and it is powered by Claude in Amazon Bedrock. Anthropic's case study on SK Telecom lists it as one of the company's two key deployments.